Genentech said, in a testimonial on Anthropic's Claude for Life Science Teams page, that Claude is helping it reshape day-to-day scientific research and lay the foundation for the autonomous labs of the future. The company described bringing Anthropic's frontier reasoning models into its lab workflows. By doing so, Genentech said, it is building the infrastructure for autonomous, closed-loop discovery, so that its scientists can design, execute and iterate better and faster.